Most Claude Platform vendors can issue user profiles and enrollment links from the same organization that serves their customers, since that is the usual arrangement when customers apply to Anthropic for zero data retention (ZDR). It qualifies only if it's on the Claude API and is without HIPAA readiness. The remaining requirement is a Verification Portal setting named **Customer use**. When none of the vendor's organizations meets all three, the next move is a request to the account team.